Can a lawyer use AI for research, drafting or litigation prep while keeping privilege and client confidentiality intact? Anthropic's answer is yes for Claude's commercial offerings, which it believes lawyers can set up to preserve both. That answer is an opinion about Anthropic's own products and should not be treated as legal advice. A firm still needs its own counsel to judge whether the specific setup it chose meets its regulatory, privilege and confidentiality duties.